**If the claude-for-manufacturing NCR comes through with `no_searchable_history`, that's basically a first occurrence, isn't it?**

No. The NCR (nonconformance report) contract in the claude-for-manufacturing plugin of anthropics/claude-plugins-official keeps `no_searchable_history` and `first_occurrence` as distinct values of `recurrence` on purpose. On receiving `no_searchable_history`, the `root-cause-capa` skill must state that history could not be searched, and it must never read the value as a first occurrence.

A second field matters as well. `prior_ncrs_found` counts earlier NCRs that the search found on the same part, defect, process or supplier. When that count is above zero alongside `no_searchable_history`, `root-cause-capa` must say that prior NCRs exist and that whether a fix held cannot be judged. This arises when earlier NCRs have no CAPA (corrective and preventive action) records to evaluate.